**I thought Claude Code always swaps models when Bedrock disables one. My request just errored out. What gives?**

It doesn't always swap. If you haven't configured a fallback model chain, a Claude Code request on Amazon Bedrock fails instead of switching in cases that include these:

- The session runs on a pinned model or an application inference profile ARN.
- The session is still on the specific Sonnet or Opus version you started it on, such as with the `--model` flag.
- Your last `/model` choice in this session was a specific non-default Sonnet or Opus version, such as Opus 4.8.
- None of the models Claude Code tries is available.

To continue, run `/model`, highlight a model your account can use, and press `s` to switch the session.